Dynamic filtering in web search comes with a tool variant for Claude 4.6 and later models, a group that includes Fable and Mythos. In the Claude API Java SDK that variant is `WebSearchTool20260318`, imported from `com.anthropic.models.messages` and used on the non-beta `client.messages()` path. An application that targets an older model, runs on Vertex, or uses a Foundry deployment hosted on Azure picks `WebSearchTool20250305` in its place.